The `thinking` parameter of a Claude API Messages request can't carry a non-null value in the form of a `JsonValue` in the Anthropic Java SDK. A `JsonValue` is the object normally passed to a builder method to give a documented JSON body parameter an undocumented or unsupported value. For a non-null `thinking`, that technique fails because the SDK reads the value before it sends the request. Both `create()` and `createStreaming()` respond by throwing an `AnthropicInvalidDataException`, so switching between streaming and non-streaming calls doesn't avoid the problem.